**Q: Which edits to a live Claude Linked billing app trigger a review? I need to change client authentication and I don't want to stall customer sign-ups.**

Changing client authentication doesn't start a review, and neither does changing the app's permissions.

Four edits do start one: the name, the logo, the homepage, and the redirect URIs. After any of these, new connections are limited to test users (the people on the app's **Test users** list) until Anthropic approves the change. If Anthropic rejects the change, that limit stays in place. Keep those four fields untouched while you're onboarding customers.

Organizations with invoiced billing, where Anthropic invoices them for API usage, are the exception: no change to their live app starts a review. All of this applies to the Claude Platform OAuth beta.